Load testing a Claude apps gateway deployment does not require sending requests upstream. Since the Claude Code 2.1.283 release (September 25, 2026), the gateway can do the work of building and signing each request, stop before forwarding it, and answer the client with a canned reply instead. The behavior is opt-in, through a block in the gateway config named `load_test_mode`.